Fast mode on Microsoft Foundry is available through the Messages API, and the supported models depend on the hosting. Microsoft Foundry (hosted on Azure) offers it for Claude Opus 5.5. Microsoft Foundry (hosted on Anthropic) offers it for Claude Fable 5.2 and Claude Mythos 5.2. Fast mode gives up to 2.5x higher output tokens per second, and on Foundry it is reached through a deployment of a model whose ID ends in `-fast`.